"Confirm Event/State Handling," step 4 of the Zoom plugin's Video SDK Unity runbook, gives three rules for a Zoom Video SDK app in Unity. Participant state is keyed by user/session IDs. Subscribe and unsubscribe transitions are reconciled for video, audio and share streams. Reconnect and device-change events are treated as first-class state transitions. The runbook belongs to the partner-built Zoom plugin in Anthropic's knowledge-work-plugins repository.